Only some of a contributor's patent claims are licensed through a contribution to claude-tag-plugins: those the Contributor can license and that are necessarily infringed by the Contribution, either alone or combined with the Anthropic product (the "Work") it was submitted to. For these claims, Anthropic and recipients of its software may make, have made, use, offer to sell, sell, import, and otherwise transfer the Work. The grant is perpetual, worldwide, non-exclusive, no-charge and royalty-free, and irrevocable apart from the exception stated alongside it in Section 3 of the Individual Contributor License Agreement v2.2.